Sales reps at a furniture wholesaler feed a pitch-prep tool in four ways: pasted call notes, catalog PDFs attached on the spot, links to suppliers' online brochures, and a price guide stored earlier. The developer wants one small function that prepares any of them for a sourced answer.

With citations on the Claude API, each item becomes a `document` block, and `source.type` declares how the content arrives:

| Input | `source.type` | Meaning |
| --- | --- | --- |
| Call notes | `"text"` | Inline plain text |
| Attached catalog | `"base64"` | Encoded PDF |
| Brochure link | `"url"` | PDF at a web address |
| Price guide | `"file"` | Upload made through the Files API, referenced by `file_id` |

Only `source` varies. The surrounding block keeps `"type": "document"`, the optional `title` and `context` fields, and `"citations": {"enabled": true}`, so the function needs just four branches for the source.